**What does "Skip for now" do in the Verification Portal?**

*A customer opened our enrollment link, clicked that, and says they're done. Are they?*

Not yet. **Skip for now** takes them into Anthropic's Verification Portal without linking the Claude Platform user profile. It's one of two choices on the **Link your partner profile** card, which lists your platform, the user profile's ID, their organization and the invitation's expiry. After login, the portal also shows your Anthropic organization's name.

To accept, an admin or owner selects **Link profile**. The confirmation reads **Profile linked**, so ask whether they saw it. They then stay in the portal, where they can view the programs available to their organization and apply.